Priya, a frontend lead, is packaging her team's tooling as a Claude Code plugin. She has a style-checking script and wants it to run by itself when something happens in a session, so that nobody has to remember to start it.

What she needs is a hook. In a Claude Code plugin, a hook is a JSON configuration that defines an event handler. The plugin-structure skill in Anthropic's plugin-dev plugin gives two places for this configuration: a file at `hooks/hooks.json`, or inline in the plugin's manifest, `plugin.json`.

Priya has no separate registration step to perform, because hooks register automatically when the plugin is enabled. After that they execute automatically in response to Claude Code events. She writes the handler into `hooks/hooks.json`, points it at her script, and enables the plugin.